`ui.domain` validation for an MCP App in Claude often fails because the developer hashed a URL other than the one Claude connects to. The `_meta.ui.domain` value contains a SHA-256 hash of the connector URL, and that hash covers the full string, including scheme, path, and any trailing slash. `https://example.com/mcp` and `https://example.com/mcp/` therefore produce different values. Hash the exact URL configured for the connector in Claude to fix the mismatch.